**`io.modelcontextprotocol/tasks` in client capabilities**

`io.modelcontextprotocol/tasks` is the identifier of the Model Context Protocol Tasks extension, which lets servers answer long-running requests with a task handle. A client declares support by listing it, with an empty object as its value, under `extensions` in `io.modelcontextprotocol/clientCapabilities`. These capabilities are per-request, so they travel in each request's `params._meta`:

```jsonc
{
  "jsonrpc": "2.0",
  "id": 1,
  "method": "...",
  "params": {
    // Other fields...
    "_meta": {
      // Other fields...
      "io.modelcontextprotocol/clientCapabilities": {
        "extensions": {
          "io.modelcontextprotocol/tasks": {},
        },
      },
    },
  },
}
```